What information has to be collected before Anthropic will use your storage? A two-person team behind a newsletter-writing tool for local shops asks this after creating their bucket. They are setting up Enterprise Frontier Safeguards (EFS) on Google Cloud, the beta (Preview) arrangement in which retained Claude prompts and responses sit in the platform's own Cloud Storage bucket, and they decided against making an encryption key.

The data controls API is how a platform tells Anthropic which buckets and keys to use. It takes three inputs:

- the number of the project that calls Claude;
- for each region, the bucket name and the bucket's project number, both found in Terraform's output;
- for each region, the ID of the platform's key.

Having no key, this team omits the customer-managed encryption key (CMEK) settings altogether and sends only the project number and buckets. The call needs admin access; a Console Admin API key can't save buckets.